**Q: Is there anything in the Claude marketplace for people working with NVIDIA FLARE?**

Yes. NVIDIA FLARE is a plugin listed in the Claude marketplace on claude.com, at claude.com/marketplace/plugins/nvidia-flare. It provides skills for NVIDIA FLARE, which the skill descriptions abbreviate as NVFLARE. The listing describes the plugin as "NVIDIA FLARE skills for federated learning conversion, job diagnosis, federated statistics, and Auto-FL optimization and reporting." That description covers four areas: converting training code for federated learning, diagnosing jobs, federated statistics, and Auto-FL optimization together with its reporting. The listing page carries an "Add to Claude" link for the plugin.